`delta.content` holds the summary in a streamed `compaction_delta`, whereas a `text_delta` keeps its text in `delta.text`. These deltas come from Python SDK streams of the Claude Messages API with threshold compaction (beta `compact-2026-01-12`, edit `compact_20260112`), which summarizes older context. The code guards the summary with `delta.content or ''`. After the loop, `stream.get_final_message()` supplies the accumulated message for the assistant turn.

```python
for event in stream:
    if event.type == "content_block_delta":
        delta = event.delta
        match delta.type:
            case "compaction_delta":
                print(f"Compaction complete: {len(delta.content or '')} chars")
            case "text_delta":
                print(delta.text, end="", flush=True)

message = stream.get_final_message()
messages.append({"role": "assistant", "content": message.content})
```